**Organization settings > Tunnels** in claude.ai (https://claude.ai/admin-settings/tunnels) is where an Owner or Primary Owner opens a Claude Enterprise MCP tunnel's page to check capacity ahead of a certificate authority (CA) replacement. A tunnel may hold two CAs at most. Under **Certificates**, every entry that isn't revoked counts toward that limit, including one that has expired. If setup created your stored CA, leave it in place until the tunnel has room for one more.